**Reading an issuer entry line by line (self-hosted Claude Managed Agents)**

A self-hosted Claude Managed Agents server learns about an OpenID Connect (OIDC) identity provider from one entry under `auth.issuers` in its settings file. Writing that entry is the middle of three jobs. Beforehand, the server is registered in the provider as an API with an identifier such as `api://cma-server`, and clients request tokens for it. Afterward, the servers are restarted.

```yaml
auth:
  issuers:
    - name: okta
      issuer_url: https://login.example.com/oauth2/default
      audiences: [api://cma-server]
      roles:
        - group: cma-admins
          role: admin
        - group: "eng-*"
          role: developer
```

**`name: okta`** is the label that identifies this issuer in log lines. The server also stores it as part of the creator of every resource, so pick it carefully. Once people have created resources, it must stay as it is.

**`issuer_url`** has to be identical to the `iss` claim inside your tokens.

**`audiences`** holds the values allowed in a token's `aud` claim. Here the only value is the identifier chosen during registration.

**`roles`** pairs a group with one of three roles: `admin`, `developer`, or `user`. When several entries match, the highest role wins. A person whose token lists both `cma-admins` and `eng-platform` matches both entries above and becomes `admin`.

One warning applies before copying this sample. Google, GitHub Actions, and some other providers sign tokens for all their customers under a single issuer URL. An outsider can therefore obtain a token for your audience, and these two `roles` entries are unsafe there. For such a provider, match on a claim whose values only your own callers hold, and list exact values without wildcards.